Claude Opus 4.7 and Claude Opus 4.8, with the IDs `claude-opus-4-7` and `claude-opus-4-8`, keep thinking off by default on the Claude API. They think only when a Messages API request sets the `thinking` parameter. The one thinking mode they support is adaptive thinking, where Claude determines when and how much to think. With the Anthropic Python SDK, the call is:

```python
import anthropic

response = anthropic.Anthropic().messages.create(
    model="claude-opus-4-7",
    max_tokens=16000,
    thinking={"type": "adaptive"},
    messages=[{"role": "user", "content": "Design a retry policy for this job queue."}],
)
```